A data engineer lets Claude Code work in auto mode, but routine jobs keep getting stopped: pushing to the company's own repository, copying files to an internal storage bucket, calling an in-house domain. Her workaround has been to run those steps by hand.

The `autoMode` setting addresses this. In auto mode, a classifier decides which actions to block and which to allow, and `autoMode` adds your own rules to those decisions. She can use it to tell the classifier which repos, buckets and domains her organization trusts, so that it stops blocking routine internal operations.

The key goes in user or managed settings and holds arrays of rules written as prose. She should include the literal string `"$defaults"` in every array she sets, since leaving it out can make her rules replace the built-in ones.